**Cloud thread defaults: branch and pull request**

A cloud thread is a thread in a Claude Code project that runs as a cloud session. When it changes code, and you haven't told it otherwise, it works on a new branch started from the repository's default branch. It opens a pull request when you ask, and it can also open one on its own for a bug fix or another concrete change. Projects are in public beta on Pro, Max, Ultra, Team, and Enterprise plans.